**What kinds of bugs does Claude's structured outputs feature get rid of?**

Anthropic points to two: schema-related parsing errors and failed tool calls. Structured outputs, announced for the Claude Developer Platform on November 14, 2025 for Claude Sonnet 4.5 and Opus 4.1, makes Claude's responses conform to a schema that the developer has defined, and Anthropic says this lets developers eliminate both kinds of failure. The company says the benefit holds across different jobs, and it gives three examples: extracting data from images, orchestrating agents, and integrating with external APIs.